**`workflow_run.phase_ended`**

`workflow_run.phase_ended` closes a phase, a named stage of a workflow run in Claude Managed Agents (beta). A workflow run executes a program that an agent wrote to run many agents. The event fires in two situations: the workflow left the phase, or the run's end closed a phase that was still open. It does not say whether the phase's work completed. Every phase that starts also ends, and it does so before the run's `workflow_run.status_ended`.